The Skills pipeline approach chains multiple Claude Skills, such as Anthropic's Excel, PowerPoint and PDF Skills, in one automated workflow. According to the Claude Cookbook notebook "Claude Skills for financial applications" (October 15, 2025), it has four key benefits. Data stays consistent across all the documents, total generation time is reduced, token usage is optimized, and the approach scales to multiple report types.